A marketing agency has a shared server that already links Claude to its asset library. To save hardware, a developer wants the same server to act as a second home for a different connection, the one serving campaign analytics. He is about to paste `mkdir -p mcp-tunnel/config && cd mcp-tunnel` into the terminal.

He should first check the directory name of the existing stack. When adding a Docker Compose host to an MCP tunnel in Claude Enterprise, a host that already runs a tunnel stack from a directory named `mcp-tunnel` needs another install name for the new install, which is the new copy of the tunnel stack.

Reusing `mcp-tunnel` replaces the existing stack's containers and can overwrite its files, which here means the asset library's stack. With a different install name, he uses that name in place of `mcp-tunnel`.